The `display` setting sits inside the `thinking` field of a Claude Messages API request. Setting it to `"summarized"` asks for a summary of Claude's thinking, the reasoning that precedes an answer, which a streaming application can print as it arrives. In the Python SDK, the argument below pairs it with the adaptive thinking type:

```python
thinking={"type": "adaptive", "display": "summarized"}
```